**Q: My `execute_command` method blocks while reading stdout. In Python, how can I put a time limit on it for Claude's bash tool without leaving child processes behind?**

Run the blocking call on a worker thread and kill the whole process group at the deadline:

```python
import concurrent.futures
import os
import signal


def execute_with_timeout(session, command, timeout=30):
    with concurrent.futures.ThreadPoolExecutor(max_workers=1) as pool:
        future = pool.submit(session.execute_command, command)
        try:
            return future.result(timeout=timeout)
        except concurrent.futures.TimeoutError:
            os.killpg(session.process.pid, signal.SIGKILL)
            session.restart()
            return f"Error: command did not finish within {timeout} seconds"
```

`session` is your persistent shell object for the Claude API's `bash_20250124` tool. Its `process` is a `subprocess.Popen` bash started with `start_new_session=True`, which gives it its own process group, and `restart()` replaces it. That group covers the shell and every process the command launched, so `os.killpg` stops them all. Return the timeout string in a `tool_result` with `is_error` set to `true`.